A class called `S3Upload`, added as a tool through the beta `MessageCreateParams` builder of the Anthropic Java SDK, gets the name `s3upload` from the default snake case conversion of its simple name. A developer may prefer another name and may also want to explain when and how the tool should be used. Two class-level annotations handle this: `@JsonTypeName` for the name and `@JsonClassDescription` for the explanation.

```java
@JsonTypeName("s3_upload")
@JsonClassDescription("Upload an object when the user asks to store a file")
static class S3Upload {
    public String key;
}
```